At a company where service tokens rotate on a schedule, a site reliability engineer sees her MCP (Model Context Protocol) server fail in Claude Code with `Server rejected the Authorization header minted by the configured headersHelper`. It worked ten minutes earlier, and she suspects the failure landed right at a rotation.

A retry may be enough. The `headersHelper` is the command that supplies the server's `Authorization` header, and Claude Code re-runs it on each connection attempt. A transient rejection, such as a token-rotation race, can therefore clear when the next attempt fetches a fresh credential. To trigger that attempt she opens `/mcp`, selects the server, and chooses **Reconnect**. If the rejection persists, the helper or its credential source needs fixing first, followed by the same **Reconnect** step. OAuth is no fallback here, because Claude Code disables it when the helper supplies `Authorization`.